**Putting together a timeline slide on tool use in the Claude API. What belongs under October 2024?**

Two entries. On October 3, 2024, Anthropic added a way to disable parallel tool use: setting `disable_parallel_tool_use: true` in the `tool_choice` field ensured that Claude used at most one tool. "At most one" is a ceiling, so word the slide that way.

On October 22, 2024, the API gained computer use tools defined by Anthropic, for use with the new Claude Sonnet 3.5. That upgraded Claude Sonnet 3.5 became available on the Claude API on the same day as the computer use tools.